**Q: I'm building an agent that reacts to production incidents through MCP events. Can it act purely on the event payload, or do I need something sturdier?**

Design it to tolerate out-of-order and duplicate events. The MCP Events extension (SEP-3415, created 2026-10-05) gives no protocol-level guarantee of ordering or exactly-once delivery, so clients and agents should expect both. An agent that needs stronger guarantees should use MCP tools to read authoritative state and should not rely solely on event payloads. Your agent could treat an `incident.created` event as a prompt to look up the incident's current state with a tool before acting.

If you also write the server, you can implement stronger guarantees there. The cursor that marks a client's position in the stream is opaque, so it can encode whatever the server needs.